**I'm new to this. I tested our telemetry destination through the Claude API and `result.type` came back as `failure`. What happened, and where do I find out why?**

A `failure` result tells you the test span was not delivered. The beta endpoint `POST /v1/organizations/telemetry_destinations/{destination_id}/test` returns a `BetaTelemetryDestinationTestFailure` object in `result` whenever the destination did not answer with a 2xx status.

Look at `error` in that result for the reason. The request to the Claude API still comes back as HTTP 200 in this case, so the body is where you see the problem. Log `error` whenever the type is `failure`, so you know what to fix before testing again.